**Worked example: a Claude Code plugin whose manifest lives in a dotfiles folder**

A developer maintains `my-plugin` in a local marketplace at `/home/user/my-marketplace`. They move the plugin's `.claude-plugin` folder into their dotfiles and leave a symlink in its place. The plugin stops loading entirely, and the **Errors** tab of `/plugin` shows:

```text
Plugin not loaded: its manifest /home/user/my-marketplace/my-plugin/.claude-plugin/plugin.json was not read, because it resolves to /home/user/dotfiles/my-plugin/.claude-plugin/plugin.json, outside the plugin directory and its marketplace directory
```

The manifest is `.claude-plugin/plugin.json`. Claude Code loads nothing from a marketplace plugin when it can't confirm that this file is inside the plugin or, for a plugin in a local marketplace, inside that marketplace. The text after "because" is the reason, and it reports what Claude Code found.

Here the reason says where the manifest resolves. That wording means either the `.claude-plugin` folder or `plugin.json` itself is a symlink leading to that location. The developer finds that the folder is the link, removes it, and puts a copy of the dotfiles folder in its place.

Two variations call for different actions. Had the reason ended with `EACCES`, the repair would be to restore execute permission on every directory leading to the manifest. That means checking the directories above the manifest, then following each symlink along the way and checking the directories leading to its target. If the reason named a resolved location but the person seeing it had only installed the plugin and didn't maintain it, the step would be to report the message to the plugin's author.